**I'm new to Infor M3. I searched purchase orders for `Put-away` and got back a number instead of the word. Is something broken, and how does Claude for Manufacturing cope with it?**

Nothing is broken. According to the Claude for Manufacturing plugin's ERP connector file, Infor M3 status codes can come back either as numbers or as names. The file gives this exact case: a purchase order searched with `Put-away` can return `"75"`, which is M3's purchase order code for put away. Because the form varies, the plugin's skills are told to key their status logic on the code. Work orders are handled separately, by their `WorkOrderStatus` name.